**What do the severity labels in `/code-review` output mean? I thought a "nit" was just a style opinion.**

Claude Code's `/code-review` uses three severities, listed here from most to least severe:

- **Important**: a bug to fix before merging, because the change under review introduces it or makes it worse.
- **Pre-existing**: a bug that was already in the codebase and that the change leaves untouched.
- **Nit**: a minor issue that's still worth fixing.

A nit is more specific than a style opinion. It's either code that breaks a rule in your `CLAUDE.md` or a bug that harms nobody, a misleading log message for example. Below `max` effort on Fable models and Claude Opus 5.5 or later, nits and pre-existing bugs are hidden by default.